**Q: Can I follow only the FTC's competition news, or is it one big feed?**

You can narrow it. The main FTC press release RSS feed, `https://www.ftc.gov/feeds/press-release.xml`, needs no authentication and covers enforcement, rules, blog posts and settlements. According to the reg-feed-watcher source catalog in Anthropic's claude-for-legal repository, whose URLs were verified as of May 2026, the FTC also offers sub-feeds by topic. For competition, use `press-release-competition.xml`. For consumer protection, use `ftc.gov/feeds/press-release-consumer-protection.xml`. A blog feed is at `ftc.gov/feeds/business-blog.xml`, and the hub for FTC feeds is ftc.gov/news-events/stay-connected/ftc-rss-feeds.